**Troubleshooting: unfamiliar names in an MCP tunnel deployment**

This entry covers MCP tunnels on Claude Platform, a research preview feature that links Anthropic's back end to MCP servers in a private network. Several components carry more than one name, which can make a deployment look larger than it is.

**"I see both `mcp-proxy` and `mcp-gateway`. Am I missing a container?"**
No. Both names refer to the proxy, Anthropic's routing component. `mcp-proxy` is the image name, the Compose service name and the Helm container name. `mcp-gateway` shows up in the container-internal config path `/etc/mcp-gateway/config.yaml`, and the Helm values use the matching prefix `gateway.config.*`. The tunnel stack consists of two containers only, the proxy and cloudflared, the connector that dials out. One stack serves one tunnel, though it may be replicated across hosts for availability.

**"Where is the image for the setup component?"**
The setup component, which provisions credentials, is the `setup` binary shipped inside the `mcp-proxy` image. In Helm it appears as the setup Job, a pre-install hook. In Compose it is the `setup` service, a profile. The same binary provides `renew-cert`.

**"No setup Job ran during my Helm install."**
Check `setup.enabled`. The setup component runs alongside the stack only with programmatic access, which the chart calls Managed mode (`setup.enabled: true`, the default). With `setup.enabled: false` the chart is in External mode, its name for manual provisioning. No setup component runs there, and you supply the tunnel token and server certificate as secrets yourself.